The draft on an editor's desk ends with a single share price, and she asks the analyst, Rafael, what happens if things go better or worse than planned. The valuation-methodologies reference of the initiating-coverage skill, in the equity-research plugin of Anthropic's anthropics/financial-services repository, says to always present a valuation range rather than a point estimate.

Three scenarios build the range. The base case is the most likely scenario, the bull case uses optimistic assumptions for revenue growth and margins, and the bear case uses conservative assumptions. The reference illustrates the format with example figures:

```
Bear Case: $38 - $40
Base Case: $42 - $46
Bull Case: $48 - $52
```

Rafael can rerun his model under each set of assumptions and report all three bands. The repository's README notes that such output is draft work for a qualified professional to review.